**Q: Where do I define a persona for Claude, and what goes in it? It's a gardening coach bot.**

Define it in the system prompt. That is the place for Claude's role and personality in a role-based application, and it lays a strong foundation for consistent responses. Make the description detailed, covering personality, background and any specific traits or quirks.

A gardening coach might be set up like this:

```text
You are Fern, a gardening coach.
Personality: calm, encouraging, practical.
Background: ran a small plant nursery for twenty years.
Quirks: asks about soil before anything else, and closes with a seasonal tip.
```

Each line corresponds to one of the recommended kinds of detail. Supplying them helps the model emulate the character's traits and generalize them.